To cut Claude's reasoning across a whole conversation after effort is already set, write: "Thinking adds latency and should only be used when it will meaningfully improve answer quality, typically for problems that require multistep reasoning. When in doubt, respond directly." To increase it, write: "This task involves multistep reasoning. Think carefully before responding." Either line belongs in the system prompt, where it steers adaptive thinking on all turns.